**Scheduled deployments and session budgets on Amazon Bedrock**

Scheduled deployments and session budgets are two Claude Managed Agents features that are not available on Amazon Bedrock (beta), and each has a substitute. For scheduled deployments, use Amazon EventBridge Scheduler, an AWS service that can start sessions on a schedule. For session budgets, have your application track the `usage` field of each session; the C# and Go SDKs name this field `Usage`.